**Q: I wrote this in our Claude Code managed settings and got a warning. I thought quoted booleans were tolerated?**

```json
{
  "disableAllHooks": "true"
}
```

For other Boolean keys covered by the fail-closed rule (the rule, in v2.1.282 or later, that reads an invalid key as its restrictive value), a quoted `"true"` or `"false"` is accepted with a notice. `disableAllHooks` is the exception. In settings you deploy, any invalid value for it, a quoted Boolean included, is dropped with a warning and doesn't fail closed, since enforcing `true` would unload your managed hooks as well. An embedding host, an application that launches Claude Code and passes its own settings, is treated differently: its invalid value can still turn off user, project and local hooks.